To get help with an overnight job that tags weather-station reports, a Go developer tried pasting whole SDK guides into his session with Claude. Pages about PHP, chat interfaces and hosted agents took up room he needed for his own code.

The `claude-api` skill, an open-source Agent Skill with reference material for building on the Claude API, avoids this through progressive disclosure. Instead of loading everything at once, Claude loads only the documentation relevant to three things: the project's language, the surface (Messages API or Claude Managed Agents, which is in beta), and the specific task, such as tool use, streaming or batches.

For this job, that means Go, the Messages API and batch processing. The skill detects Go from project files such as `go.mod`. In Claude Code, where the skill is bundled, he stops pasting guides and asks Claude to help build the batch job with the Claude API.